**Add rule** is the button that creates a routing rule in Claude for Government, a rule that places matching people in an organization. Before clicking it, the tenant administrator chooses the match type (for sign-in rules), picks the value, and selects the target organization. The new rule lands at the bottom of the list, so it needs reordering if it should have a different priority. Each rule also has **Remove** next to it, which asks for confirmation.